Elena, a night-shift dispatcher in Ohio, has been screenshotting her sleep app and reading the charts herself. She has a Claude Max plan and Android 14, so she asks Claude for Android to analyze her sleep. It shows her step counts but nothing about sleep.

Claude for Android gets health data through Health Connect, Android's central store for data from fitness apps and wearables. The feature is in beta on Pro, Max, and Ultra plans, for US users on Android 14 or later. Two links have to be in place. Health Connect must be installed, with Elena's fitness apps, including the sleep tracker, connected to it. Claude must also be granted access to the relevant data types, which she verifies in Settings > Apps > Health Connect > App permissions > Claude. These permissions are managed separately from Claude's other app permissions.